**We tuned how hard our model "thinks" a while back. When a newer model comes out, we should redo that tuning rather than carry the setting over, correct?**

Correct. Anthropic's article "How to evaluate new models" advises re-testing every effort level when a new model lands. Effort settings determine how much a model reasons, checks, and explores before it answers. More effort often equals more tokens, so finding the right default setting for your work is how you balance quality and cost. The article backs the advice with Optiver, Deloitte, and Factory, each of which found that a new model at a lower effort setting matched or beat an earlier model at a higher one.